**What does the commercial-legal plugin's setup interview ask at the end of the part about my team?**

It asks what hurts right now. The cold-start-interview skill, in the commercial-legal plugin of Anthropic's claude-for-legal repository, learns how a contracts team works and writes a practice profile from the answers. Part 1 covers the team, and it closes with two questions. The first is "What's the thing that lands on your desk that makes you groan?" The second asks where the bottleneck actually lives, and it offers three candidates: review time, negotiation cycles, or chasing approvals. After those questions the interview moves on to Part 2, the playbook.